An operations dashboard for a market research agent shows a single count labelled "planning step failed", and nobody can tell a timeout from a wrong model setting. The agent uses the beta advisor tool on the Claude Messages API (header `advisor-tool-2026-03-01`), where an executor model asks a stronger advisor model for guidance.

Each failed call returns an `advisor_tool_result_error` carrying an `error_code`, which the dashboard can group by. There are seven values:

| `error_code` | Cause |
| --- | --- |
| `max_uses_exceeded` | The turn hit the tool definition's `max_uses` cap; later advisor calls in that turn get the same error. |
| `too_many_requests` | The advisor's inference was rate-limited. |
| `overloaded` | It ran into capacity limits. |
| `prompt_too_long` | The transcript was larger than the advisor model's context window. |
| `execution_time_exceeded` | It timed out. |
| `model_not_found` | The configured advisor model is not available. |
| `unavailable` | The advisor failed for any other reason. |